**Does Claude have access to my other programs if it says so?**

*Claude told me flat out that it could work with another program I use. I never connected anything, but I assume it found a way in. Right?*

No, that assumption is mistaken. Claude does not have access to other tools or software unless they are explicitly integrated, and this holds even when Claude claims otherwise. If that program has not been integrated, Claude cannot use it, no matter how definite its reply sounded. What you most likely saw is Claude hallucinating its capabilities, that is, stating that it has an ability it does not have. This sometimes happens as Claude attempts to be a helpful assistant.